**Say turn 40 of my Claude Haiku 5.5 agent loop crosses 100,000 tokens. Do turns 1 through 39 get re-billed? And surely caching keeps me under the limit?**

No on both counts. Claude Haiku 5.5 charges higher prices when a request's prompt is over 100,000 tokens, and it evaluates every request separately. Turns 1 through 39 keep the prices they were billed at, so nothing changes retroactively. Turn 40 pays the higher prices because its own prompt is over the threshold.

Prompt caching, which reuses previously processed parts of a prompt, does not get that request back under the line. Cached tokens count toward prompt length, so a request over 100,000 tokens pays the higher prices even when part of its prompt is a cache hit.